Sorting by a header click in dashboards from Anthropic's build-dashboard skill (data plugin, anthropics/knowledge-work-plugins) begins in descending order for any column not already sorted. Clicking the same column again toggles the direction between `'asc'` and `'desc'`. An arrow marks only the active column, ▲ for ascending and ▼ for descending:

```javascript
const arrow = sortCol === col.field
    ? (sortDir === 'asc' ? ' ▲' : ' ▼')
    : '';
html += `<th onclick="sortTable('${col.field}')" style="cursor:pointer">${col.label}${arrow}</th>`;
```

Those pointer-cursor header cells all call one global function, `window.sortTable(field)`.